To save one configuration setting, a developer at a coworking space booking app reads the log's name from the same API response that supplies the public keys, then uses it as the expected value when checking signed statements.

The keys come from the Access Transparency transparency log (beta) in the Claude Platform Compliance API:

```bash
curl --fail-with-body -sS \
  "https://api.anthropic.com/v1/compliance/transparency_log/keys" \
  -H "x-api-key: $ANTHROPIC_COMPLIANCE_ACCESS_KEY" \
  -H "anthropic-version: 2026-10-21"
```

The JSON has three top-level fields: `type`, which is always `transparency_log_keys`, `origin`, and `log_keys`, the verifier keys. The `origin` field is informational only, so the shortcut should go. The expected origin has to be built by the developer as `axt.anthropic.com/<organization UUID>`, with the UUID taken from the Organization page in the Claude Console. Each checkpoint's origin line is then compared with that derived string, which does not come from the API being verified.